Before she uploads anything to her school district's admin portal, Grace likes to check that a file is well formed. She has just generated the XML that deploys the Claude Office add-in to staff and wants a test to run first.

Anthropic's `claude-for-msft-365-install` plugin gives this command for validating the generated manifest:

```bash
npx --yes office-addin-manifest validate manifest.xml
```

A pass does not guarantee that Microsoft 365 Admin Center will take the file. It can still reject the upload, for example with "An add-in with this ID already exists", or accept a re-upload and change nothing because the ID and version match what it has cached. If either happens, Grace matches the symptom to its fix, edits `manifest.xml` directly, and runs the validation command again on the edited file.